Anthropic sums up Claude Sonnet 5.6 in one phrase: "the best combination of speed and intelligence." The model is built for coding, agent, and enterprise workloads that are well scoped. Its typical uses are bug fixes, targeted code generation, data analysis, content creation, visual understanding, and agentic tool use. On the Claude API its model ID is `claude-sonnet-5-6`.